**Allowed API paths in a Claude Tag authorization server connection**

**Allowed API paths** lists the paths Claude may use, such as `/graphql`, when an **Allowed API hosts** entry or wildcard covers the token endpoint's own host. Claude Tag permits that overlap only if the endpoint's address has a folder of its own, like `/oauth2` in `https://auth.example.com/oauth2/token`. Each listed path covers everything beneath it. A path that overlaps the token endpoint's folder isn't allowed. Write paths without wildcards, since `*` matches only a literal `*`.